Some agent decisions are risky enough that a person should weigh in before they are recorded. In the fraud-review agent from the Claude Cookbook's MongoDB Atlas recipe, the agent works through the data retrieved from MongoDB, halts on such calls until a human responds, and afterwards stores its verdict in the database. The pause comes from Claude Managed Agents itself, which provides a native human-in-the-loop gate named `requires_action`.